**`builtinToolPolicy` for Web Fetch**

`builtinToolPolicy` is the configuration key in Claude Desktop on third-party (3P) where an administrator can require approval for Web Fetch, the built-in tool that retrieves the contents of a specific URL. Setting `WebFetch` to `"ask"` in this key makes Claude ask the user before every fetch, rather than opening some pages without a question.